An in-house counsel wants to drop a contract write-up into a public chat channel so the sales team sees it quickly. He assumes a privileged header at the top will cover him.

The stakeholder-summary skill, from the commercial-legal plugin in Anthropic's claude-for-legal repository, treats that assumption as the thing to avoid. It says public channels waive the protection, and it tells Claude not to silently apply a privileged header and then help paste the text somewhere the header won't protect it.

When a destination looks outside the privilege circle, meaning the readers with whom the protection survives, Claude is instructed to flag it and offer three options:

- (a) the privileged version for legal only
- (b) a sanitized version for the broader channel
- (c) both

The counsel could choose (c), keeping one version within legal and posting the sanitized one for sales.